# Worked example: a rootless Docker failure in the `openshell/` quickstart

Suppose a developer runs the `openshell/` self-hosted sandbox demo from anthropics/claude-quickstarts on a machine with rootless Docker. In this demo the host polls a work queue, and `on-work.sh` creates an NVIDIA OpenShell sandbox for each claimed Managed Agents session.

**The symptom.** `openshell doctor check` reports no problem. The developer creates a session, the script logs `(creating)`, and roughly 15s later it exits 1 with two messages:

```
ControlSupervisorStartFailed: Docker supervisor exited before becoming ready
failed to connect to OpenShell server
```

**The diagnosis.** Every sandbox has a supervisor container on host networking that contacts the OpenShell gateway at `127.0.0.1`. With rootless Docker that address belongs to RootlessKit's loopback, so the host's gateway is never reached.

**The attempted repair.** The demo's runbook records what worked on the single rootless host that was tested. The developer sets `grpc_endpoint = "https://10.0.2.2:17670"` under `[openshell.drivers.docker]` in `gateway.toml`, then adds the address to the server certificate:

```
openshell-gateway generate-certs --output-dir ~/.local/state/openshell/tls --server-san host.openshell.internal --server-san 10.0.2.2
```

The command logs `server TLS certificate refreshed for current SAN set`. A gateway restart follows, and the gateway still binds `127.0.0.1`. Success on this machine is not guaranteed. The address leads to the host only when slirp4netns was started without `--disable-host-loopback`; the stock `dockerd-rootless.sh` from Docker normally includes that flag, and nobody has tested that case.

**The leftover session.** Sending a `user.message` to the original session with `ant beta:sessions:events send` returns 400 `waiting on responses to events [...]`. That is what follows when `on-work.sh` exits non-zero on a session's work item: the agent's tool call went unanswered, and no retry happens. Once the logged error is resolved, the developer creates a new session.